# On-call runbook: effort errors from a Claude API service with thinking off

**Alert.** A spike in 400 `invalid_request_error` responses whose message mentions `output_config.effort`, the setting that holds the effort level.

**Step 1: identify the message.** Two separate errors involve effort while thinking is off. One begins with `messages.` and an index. The other begins with `output_config.effort`.

**Step 2a: the message begins with `messages.`** Its template is:

```text
messages.{i}: output_config.effort '{level}' differs from the '{current}' in effect before it; effort cannot change when thinking is disabled on this model. Use effort '{current}', or enable thinking.
```

A per-message effort change set a different level during the conversation while thinking was off. Copy both quoted levels into the incident log. The first is the new level, and the second is the level that applied before it. For example, `'low'` followed by `'high'` shows an attempt to drop from `high` to `low`. Take the change out of the conversation, or use adaptive thinking.

**Step 2b: the message says the level "is not supported when thinking is disabled on this model".** The request combined `xhigh` or `max` effort with thinking off on Claude Opus 5, Claude Sonnet 5.5 or Claude Haiku 5.5. If the service has to keep thinking off, lower the level. On Claude Opus 5 that looks like this:

```json
{
  "model": "claude-opus-5",
  "thinking": {"type": "disabled"},
  "output_config": {"effort": "high"}
}
```

Otherwise switch to adaptive thinking by deleting `thinking` or sending `{"type": "adaptive"}`.

**Step 3: both messages appear in the logs.** Adaptive thinking fixes both with one change. Keeping thinking off takes two: lower effort to `high`, and remove the per-message change.